The eval runner in the single agent loop kit's example, `examples/support-desk`, writes the same results layout that the Claude Code command `/claude-api build-eval` uses. As a result, `/claude-api hillclimb` and its report work on those results directly. The example is a small, runnable support agent with a router and six subagents, and its runner is `evals/run_eval.py`. In the kit, `/claude-api hillclimb` is the command for tuning a skill or tool description when a fold comes up short.